Parallel Claude requests with a shared prefix can miss the cache if all of them go out at once. The fix is ordering: hold the remaining requests until the first one has a response, and release them afterward. The reason lies in how prompt caching times availability, since a cache entry can't be read by other requests until the first response has started.